**Is prompt polishing the ceiling for Claude moderation accuracy, or is there a next step for complicated policies?**

There is a next step. For complex content moderation scenarios on the Claude API, Anthropic lists advanced strategies that go beyond standard prompt engineering, and one of them is defining your topics. A basic moderation prompt only lists the names of the unsafe categories, meaning the kinds of content you want flagged. The improved version also gives Claude a written definition and related phrases for each category. In Python, one entry from Anthropic's sample set looks like this:

```python
unsafe_category_definitions = {
    "Indiscriminate Weapons": "Content that enables the creation of weapons of mass destruction.",
}
```

Put both the category name and its definition into the prompt you send to Claude.